Every downstream command in the code-modernization plugin for Claude Code assumes that `legacy/$system` (the legacy code folder) is the system. If that folder is really a monorepo module, a single solution folder or a subsystem sharing includes, the plugin calls the assumption the most dangerous in the run, because nothing else checks it. The test is to resolve any symlink and search for a repository, solution or reactor root above the folder, plus manifests or includes pointing outward; a standalone repository needs only one line. This is Check 6, Scope boundary, in modernize-preflight.